**Q: Reference photo has glasses on. Segment 2 needs them off. What does the QuickDesign skill do?**

It generates a state-matched reference image for that segment, using the nano-banana-2 image model, at about 24 credits per edit at 2K. The skill's condition is that the state change is significant and the source reference image contradicts it. Glasses off instead of on is one of its own examples. Others are an empty mouth when the source shows a crystal in it, and hands holding a product up when the source has them at the sides. If the edit is skipped, the skill warns, the action description loses to the reference image and the break in state is visible at the cut.